**Between our staff and Anthropic, who can open the Transcripts that EFS drops in our bucket? I'm drafting the access policy.**

Your side can read them; Anthropic's identities can't. Enterprise Frontier Safeguards (EFS, in beta) writes Transcripts, copies of your prompts and responses, in a form your team can read. That makes your bucket permissions the thing to plan carefully. Don't assume the bucket holds only flagged traffic: Transcripts might include requests that never lead to a Safety Case, so decide who can read that bucket with that in mind. Anthropic can read the Safety Cases and your Safety Case Responses stored there, but its identities can't read your Transcripts, on either Amazon S3 or Google Cloud Storage.